**`defer_loading: true` from the first request**

`defer_loading: true` is set on a tool definition in the Claude API so that tool search can load the tool inline. For prompt caching, the useful pattern is to include the tool in the very first request with this flag:

```json
"defer_loading": true
```

That replaces adding the tool to the array later. Prepending a tool to the tools array in the middle of a conversation is the likely cause when adding a tool breaks the cache.